Data that sits in Hugging Face, Kaggle or Google Sheets can be brought into a fine-tuning workflow from a chat with Claude. The imported dataset is then run through a processing pipeline that adapts it, and quality evaluations are available for review. Both the pipeline and the import capability come with Adaption, a plugin in the Claude marketplace that connects Claude to an Adaption account.